**Spotting an unset variable for a shared MCP server**

A teammate who clones a repository may forget to set the environment variable that a project-scope MCP server needs for its API key. Say the team's `.mcp.json` refers to `${ROOMS_API_KEY}` and the teammate has never set `ROOMS_API_KEY`. The server then gets that placeholder text rather than a key. Claude Code flags the problem with the warning `Missing environment variables: ROOMS_API_KEY`, which names the unset variable. To see the warning, run this in a terminal:

```bash
claude mcp list
```